To show what a character pack for its ESP32 desk pet looks like, the claude-desktop-buddy repository from Anthropic includes a worked example. A character pack is a set of GIFs plus a manifest that maps them to the pet's states. The example sits in the folder `characters/bufo`, and the character it contains is a frog named Bufo.